Quality standards and compliance protocols are two components of the AI governance framework in Anthropic's Enterprise AI Transformation Guide for Life Sciences. Quality standards set review requirements and accuracy thresholds, defining when outputs need human verification and when they can proceed. Compliance protocols meet regulatory requirements across jurisdictions, from GDPR to FDA regulations and Good Practice (GxP) standards.